**Q: I went looking for the Managed Agents MCP server example in the claude-cookbooks repo and only found a short notice. Where is the code now?**

It moved to the Claude Quickstarts repository. The example that used to sit at `managed_agents/cma-mcp` in anthropics/claude-cookbooks now lives at `claude-quickstarts/managed-agents/mcp-server-typescript`. The full address is:

```
https://github.com/anthropics/claude-quickstarts/tree/main/managed-agents/mcp-server-typescript
```

What remains in the old cookbook folder is a README titled "Managed Agents MCP server has moved", which points to the new location and lists the changes that affect people who set up the old version. Claude Managed Agents, the product this example is built around, is Anthropic's hosted runtime for stateful, tool-using agents.